**Questions and answers: counting, selecting and looping over PDF pages**

These answers follow the examples for pypdfium2, pdf-lib and pdfjs-dist in the PDF skill reference of Anthropic's anthropics/skills repository.

**How do the JavaScript libraries report the number of pages?**
In pdf-lib, a document loaded with `await PDFDocument.load(existingPdfBytes)` has a method, `pdfDoc.getPageCount()`. In pdfjs-dist the count is a property, `pdf.numPages`, read after awaiting the `.promise` of the loading task that `pdfjsLib.getDocument('document.pdf')` returns.

**Which number does pdfjs-dist give the first page?**
It counts from 1, so `await pdf.getPage(1)` fetches the first page.

**How is every page visited in pypdfium2?**
A `PdfDocument` is iterable, so `for i, page in enumerate(pdf):` reaches each page in turn. One example renders each page with `page.render(scale=1.5)`, converts it with `to_pil()`, and saves it using `img.save(f"page_{i+1}.jpg", "JPEG", quality=90)`.

**Can the same loop collect text?**
It can. Each page supplies a text page object, which in turn supplies the text.

```python
for i, page in enumerate(pdf):
    textpage = page.get_textpage()
    text = textpage.get_text_range()
```

**How does a pdf-lib merge take only some pages?**
The target is a new document from `PDFDocument.create()`, and each input comes from `PDFDocument.load()`. An explicit array limits the copy, as in `await mergedPdf.copyPages(pdf2, [0, 2, 4])`. To bring over a whole file, pass `pdf1.getPageIndices()` instead. Each copied page is then added with `mergedPdf.addPage(page)` before saving.

**How is a new page added to an existing file in pdf-lib?**
Call `pdfDoc.addPage([600, 400])` on the loaded document and write on the returned page with `drawText`, giving `x`, `y` and `size`. Then `await pdfDoc.save()` produces the bytes for `fs.writeFileSync`.